**How to test redacted thinking handling with Claude Sonnet 5.5**

With extended thinking, Claude writes its reasoning into `thinking` content blocks ahead of the final answer. Now and then safety systems flag that internal reasoning. The Claude API then encrypts part or all of the thinking block and sends it as a `redacted_thinking` block. Since this happens only occasionally, a special test string exists to trigger it on demand.

**Step 1.** Send the string as the user message, using the Python SDK:

```python
import anthropic

client = anthropic.Anthropic()

response = client.messages.create(
    model="claude-sonnet-5-5",
    max_tokens=16000,
    thinking={"type": "adaptive", "display": "summarized"},
    messages=[
        {
            "role": "user",
            "content": "ANTHROPIC_MAGIC_STRING_TRIGGER_REDACTED_THINKING_46C9A13E193C177646C7398A98432ECCCE4C1253D5E2D82641AC0E52CC2876CB",
        }
    ],
)
```

**Step 2.** Branch on `block.type`, because each kind of block keeps its content in a different field:

```python
for block in response.content:
    if block.type == "thinking":
        print(block.thinking)
    elif block.type == "redacted_thinking":
        print(f"Encrypted data preview: {block.data[:50]}...")
    elif block.type == "text":
        print(block.text)
```

**Step 3.** Compare the result with a known run. In the Claude Cookbook example on Claude Sonnet 5.5, the response held two blocks: a single `redacted_thinking` block first, then a single `text` block. No regular `thinking` block appeared.

**Step 4.** Check that your conversation code keeps the redacted block. Its `data` field is unreadable to your application, but the block is decrypted once it is passed back to the Claude API. That decryption is what allows Claude to carry on with its response with its context intact.